A weather-alert app keeps its operational tooling in one repository: deploy scripts, helper code for its forecast-writing agents, and alert rules. A search for the word "onprem" returns dozens of hits, and the developer wonders which ones matter for the move off release 0.15.0.

Self-hosted Claude Managed Agents changed names after 0.15.0: what was `cma-onprem` is now `cma-server`. The hits to update are scripts, imports, and alerts that name a command or an SDK helper package.

Kubernetes object names are handled separately. If the server's Deployment is named `cma-onprem`, the developer sets `earlierNames` to `true` in the server values file and uses the earlier object names in commands. If it's named `cma-server`, the value is `false`.